A university's IT developer works on a locked-down build server where cURL is the only HTTP tool installed. He has to manage Claude in the campus Slack from there and needs to know exactly what each request must carry.

He is calling the Claude Tag API, which manages Claude Tag in Slack, is in beta, and serves Claude Enterprise organizations only. Three headers go on every cURL request, shown here with his Enterprise Admin API key read from `ANTHROPIC_API_KEY`:

```
-H "x-api-key: $ANTHROPIC_API_KEY"
-H "anthropic-version: 2026-10-21"
-H "anthropic-beta: experimental-claude-tag-2026-10-21"
```

A request with a JSON body carries a fourth:

```
-H "content-type: application/json"
```

The `x-api-key` header holds the key, `anthropic-version` is `2026-10-21`, and `anthropic-beta` is `experimental-claude-tag-2026-10-21`. The SDK and the `ant` CLI would supply the last two themselves, but with cURL he writes them out.